Tool input handling is a review item for the two oldest starting models in a Claude Opus 5.6 migration. If your Messages API code runs on Claude Opus 4.5 or Claude Opus 4.1, check how it reads tool input. The migration checklist limits this step to that pair, so it is absent for Claude Opus 4.6 and later Opus models and for the Sonnet models.